An `ant apply` run in CI can create some Claude API resources and then fail before finishing. Those resources are still noted in the lockfile, so the file is worth saving whether the apply step succeeded or not. The job therefore ends by committing `claude-lock.json` to the default branch in both cases. A GitHub Actions workflow gets this behavior by marking the lockfile commit step with a condition that runs it regardless of earlier failures, `if: always()`.